After a trade show, the founder of a packaging startup has new contacts to record and several deals that have moved forward. He keeps his customer data in Day AI, an AI-Native CRM, and asks whether connecting it to Claude allows changes to records or only reading them.

The Day AI Connector's tool list in the Claude marketplace includes tools for writing. `create_or_update_person_organization` concerns people and organizations, `create_or_update_opportunity` concerns opportunities, and `create_or_update_pipeline_stage` concerns the stages of a pipeline. A fourth tool in the same family is `analyze_before_create_or_update`. The `create_or_update` in the first three names covers both of the founder's cases, since his new contacts need records created and his existing deals need records updated.